`--disallow-tools` is a flag that Claude Code 2.1.299 added to `claude plugin eval`, the command for plugin eval runs. It keeps specific built-in tools out of those runs, and the changelog gives Agent as an example of such a tool. The release added a counterpart for eval cases as well: a case field named `disallowed_tools`, which serves the same purpose.